A support technician's viewer stays blank when a customer begins showing their desktop. Priya, who wrote the Windows viewer, had asked the user object for the picture with `GetShareCanvas()`.

According to the Zoom plugin's screen share guide in Anthropic's knowledge-work-plugins repository, that call doesn't give access to the active share stream in the Zoom Video SDK. The `IZoomVideoSDKShareAction*` from the `onUserShareStatusChanged` callback must be used. On `ZoomVideoSDKShareStatus_Start` for a remote user, the guide's `ScreenShareManager` example gets the canvas with `action->getShareCanvas()` and calls `subscribeWithView` with its share window handle, `mainShareWindow_`, and `aspect`, a `ZoomVideoSDKVideoAspect` value chosen by share type. It records the subscription in its tracking vector only if the call returns `ZoomVideoSDKErrors_Success`:

```cpp
IZoomVideoSDKCanvas* shareCanvas = action->getShareCanvas();
if (!shareCanvas) {
    return;
}

ZoomVideoSDKErrors ret = shareCanvas->subscribeWithView(
    mainShareWindow_,
    aspect
);

if (ret == ZoomVideoSDKErrors_Success) {
    ShareSubscription sub = {action, user, type, true};
    activeSubscriptions_.push_back(sub);
}
```